On Monday morning, Priya, who leads growth at a language-learning startup, has a pile of findings about her team's Reddit campaigns and no order in which to tackle them. Her manager expects a ranked list of next steps that a person has checked.

The skill for this is reddit-ads-action-plan, part of the Reddit Ads Optimizer – Automations.app plugin in the Claude marketplace. Its listing describes its job as: "Turn Reddit Ads evidence into a prioritized human-reviewed action plan."

That description has three parts. The input is evidence from Reddit Ads, which is what Priya has collected. The output is an action plan with priorities, which gives her the order she lacks. The plan is also human-reviewed, so a person's check is part of the process. Like the plugin's other skills, reddit-ads-action-plan is listed as read-only. Priya gets it by adding the plugin to Claude from its marketplace page.